**Two ways a policy failure shows up in the collector**

Claude Code may state on its own that it left out an organization's Claude Desktop policy, or it may list none of the rules sent with that policy as managed policy. Claude Desktop (3.6556.1 or later) logs the first case with `reason` set to `claude_code` and the second with `rules`. A `backend_kind` of `ssh` marks an SSH remote session, while `wsl` marks a Code session in WSL. Recovery leaves no trace in telemetry, since no event marks it. The OpenTelemetry event that carries these values is `desktop_ssh_policy_check_failed`.